`IZoomVideoSDKDelegate`, the session event interface of the Zoom Video SDK for Linux, has five device callbacks and four network callbacks in the API reference of the partner-built Zoom plugin (anthropics/knowledge-work-plugins). The device group covers volume, audio device status, microphone test status, the selected audio device and the camera list. The network group covers video network status, proxy detection, proxy settings and failed SSL certificate verification.

```cpp
// Devices
virtual void onMicSpeakerVolumeChanged(unsigned int micVolume,
                                      unsigned int speakerVolume) = 0;
virtual void onAudioDeviceStatusChanged(ZoomVideoSDKAudioDeviceType type,
                                       ZoomVideoSDKAudioDeviceStatus status) = 0;
virtual void onTestMicStatusChanged(ZoomVideoSDK_TESTMIC_STATUS status) = 0;
virtual void onSelectedAudioDeviceChanged() = 0;
virtual void onCameraListChanged() = 0;

// Network
virtual void onUserVideoNetworkStatusChanged(ZoomVideoSDKNetworkStatus status,
                                            IZoomVideoSDKUser* pUser) = 0;
virtual void onProxyDetectComplete() = 0;
virtual void onProxySettingNotification(IZoomVideoSDKProxySettingHandler* handler) = 0;
virtual void onSSLCertVerifiedFailNotification(IZoomVideoSDKSSLCertificateInfo* info) = 0;
```